Ben's fitness-coaching plugin has been live for months, and this morning's release failed a check. He's worried that users opening the listing will now find nothing, or a broken build.

They won't. A listing in Anthropic's directory keeps serving the last published version until a new version is published. That holds when a new version doesn't pass, and also when it is held for a reviewer, meaning an Anthropic reviewer must read and clear it before it can go live.

One case changes what happens to his next releases. If the security scan fails a new version, later versions also wait until an Anthropic reviewer clears the plugin, so a clean follow-up commit won't go live by itself. Ben can see each scanned commit's result on the **Versions** tab in the developer portal at claude.ai/directory/manage.